**The compatibility contract behind `anthropic-version`**

Every request to the Claude API names the version of the API that it was written against. It does so in a required request header:

```
anthropic-version: 2026-10-21
```

Code that makes HTTP calls by hand has to add the header itself. Anthropic's client SDKs set it automatically, so applications built on an SDK don't write that line.

A version is a date. Three exist: `2023-01-01`, which was the initial release, `2023-06-01`, and `2026-10-21`, the latest. Anthropic's recommendation is to use the latest version whenever possible.

The header matters because each version carries a guarantee. For any given version, Anthropic preserves two things: the existing input parameters and the existing output parameters. A field that an application sends or reads under that version remains in place. In general, usage that follows the API as documented in the reference will not be broken.

The guarantee does not freeze the API, however. Four kinds of change can arrive while the version string stays the same:

1. New optional inputs can be added.
2. New values can appear in the output.
3. The conditions that trigger a specific error type can change.
4. Enum-like output values, meaning fields that take one of a set of named variants, can gain variants. Streaming event types are an example.

These allowances shape how client code is written. A response validator that rejects unrecognized values, or a `switch` statement with no default branch, can fail on a permitted addition even though the application never changed its `anthropic-version` value. Error handling that assumes a given error type always has exactly the same cause is exposed in the same way.